Who issued this token, and which workload does it describe? Every JWT presented for Workload Identity Federation with the Claude API answers both questions through its claims. The provider is named by `iss`; the individual workload is named by `sub` and additional claims. Obtaining the JWT rarely requires new infrastructure, because most platforms already expose one: Azure through its Instance Metadata Service (IMDS), Google Cloud through the metadata server, GitHub Actions through an OIDC endpoint, and Kubernetes as a projected service-account token.